A head of IT at a logistics company has run Claude on the Team plan for a year. Several more departments now want access, and the security lead has asked for stronger controls before approving a wider rollout. The IT head worries that a different plan would take away things people already rely on.

The Claude Enterprise plan fits this case. Anthropic designed it for organizations that need advanced security, compliance controls, and AI that scales across their teams. It contains everything in the Team plan, so no Team feature is lost, and it adds security and compliance features such as audit logs, SCIM, and custom data retention controls. The IT head should budget differently, though: an Enterprise seat fee covers access only, and all usage is billed separately at API rates.